Claude Tag can be customized for a workspace, and a team's tools can be connected to it. Both tasks fall to whoever sets Claude Tag up for the team's channels. The Claude Academy course "Introduction to Claude Tag" lists a next resource on each of the two for that person: one on customizing for the workspace and one on connecting your team's tools.